A lab's research programmer, Yuki, wants to start Claude Code so that it can't browse the rest of the workstation, apart from the team's reference documents in `/opt/shared/reference-docs`.

One launch command sets this up by passing two keys through the `--settings` flag:

```bash
claude --settings '{"permissions":{"blockReadsOutsideWorkingDirectories":true,"blockReadsExemptPaths":["/opt/shared/reference-docs"]}}'
```

The first key, `blockReadsOutsideWorkingDirectories`, makes Claude's file tools refuse reads outside the working directories. The second, `blockReadsExemptPaths`, releases the listed absolute path from that block, leaving Yuki's permission rules and mode to govern reads there. The flag matters because the exemption key is Host only and doesn't take effect from ordinary settings files.

The exemption requires Claude Code v2.1.315 or later and doesn't change what sandboxed commands can read. It has no effect with `--restricted`, or in a background session on v2.1.323 or later.